**Two blank states of the URL policy option**

The URL policy option of the Claude browser toolset (beta, in the Python and TypeScript SDKs) can be left blank in two ways, and they have opposite results. If you omit it, the SDK checks no URL, and the Claude API doesn't filter the URLs that Claude opens. If you pass `None`, the SDK refuses every `navigate` call to a URL. In TypeScript, `urlPolicy: null` refuses and `undefined` counts as omitted. Below, `MyBrowser` is your driver class and `backend` is the object that operates the browser.

```python
MyBrowser(backend)                   # no URL is checked
MyBrowser(backend, url_policy=None)  # every navigate to a URL is refused
```